**Spreadsheet screenshots lose their small digits in the Claude API**

*My 4K screenshots are crisp, yet Claude Sonnet 4.6 misreads cell values. I thought bigger was always better.*

Size helps only up to the model's limit. An image that is too large gets downscaled before Claude processes it, and small text can become harder to read as a result. Claude Sonnet 4.6 is on the standard tier, where a 3840x2160 px image shrinks to 1456x819 px. Consider resizing the image yourself, cropping it, or doing both before sending.

If you'd prefer a failure to a silent resize, mark the image block with `"oversized_image": "error"`, using the block's `transformations` field. The oversized image is then rejected with an error. This matters for coordinate workflows, where Claude returns pixel positions relative to the resized image.